Version 1.0.1 is the number listed, and Ashwin Bhat of Anthropic is the author credited, in the README of the plugin that supplies the `/new-sdk-app` scaffolding command and two verifier agents for Python and TypeScript Claude Agent SDK projects. That plugin is agent-sdk-dev, titled the Agent SDK Development Plugin, and it lives in Anthropic's claude-plugins-official repository on GitHub.